Samir, a security analyst, wants the audit trail of his company's Claude sign-in service to show where each developer really connected from, even though all traffic arrives through a load balancer. A colleague proposes trusting the whole office network.

The fitting setting is the Claude apps gateway's optional `listen.trusted_proxies` in `gateway.yaml`, which takes CIDRs or IPs of frontends. When it is set, the gateway trusts `X-Forwarded-For` only from those peers and records the real client IP for per-IP rate limiting and audit.

Samir rejects the office range, since no address or range that developers connect from belongs on the list. A frontend belongs there only if the last `X-Forwarded-For` entry it passes on is one no developer wrote. One that appends each connection's address qualifies; one that passes the header on as developers send it doesn't.